**It's been more than 72 hours. Why hasn't Claude Desktop restarted for the installed update?**

*We have `disableAutoUpdates` and `installedUpdateEnforcementEnabled` on, yet some laptops and a few Wayland machines still run the old version days later.*

The `installedUpdateEnforcementHours` timer isn't wall-clock time. It counts only hours when Claude Desktop is open and the device is awake, and the restart also waits while Claude is mid-task on the device.

Leaving the key unset adds more delays. The restart waits for 10 minutes without input, and macOS waits up to 72 hours more while the keychain is locked. On systems that report no idle time, such as some Wayland sessions, an unset key never triggers a restart. Set a number from 1 to 72 on those machines.